After changing a credential stored in a Claude API vault, a caller can read the updated credential from the response to the same request. A success returns status 200 with the credential object as JSON. In a sample body, the keys are `id`, `vault_id`, `type`, `display_name`, `auth`, `metadata`, `created_at`, `updated_at` and `archived_at`, and secrets are omitted. This body comes from the beta Update a Credential endpoint, `POST /v1/vaults/{vault_id}/credentials/{credential_id}`, which is sent with `anthropic-beta: managed-agents-2026-04-01`.